An auction house has two kinds of machines picking up work for its lot-description agents: the standard Kubernetes install, and a few workers that a developer set up by hand with their own credential. She wants one renewal script for both.

Self-hosted Claude Managed Agents needs two procedures here, because renewal of an environment key (the 365-day credential used to poll the server) depends on who created the key.

- **Created by the Helm charts:** run the server chart's `helm upgrade` at least once in the key's last 60 days, then restart the dispatcher so that it reads the new key.
- **Created by you for your own workers:** the charts renew only their own key and leave this one alone. Replace it with `cma-server-admin`, the admin CLI at the top of the release archive: mint a new key, move the workers to it, then revoke the old one.